**Processing a work item handed over by `ant beta:worker poll --on-work`**

An `ant beta:worker poll --on-work` script can hand a claimed work item from a managed agent's self-hosted environment to a fresh process. That process has nothing left to poll for and only needs to serve the one item. The command has already set `ANTHROPIC_WORK_ID`, `ANTHROPIC_ENVIRONMENT_ID`, `ANTHROPIC_SESSION_ID` and `ANTHROPIC_ENVIRONMENT_KEY`, so no identifiers need passing in code. In the Anthropic Python SDK, the async beta method that picks them up is the worker's `handle_item`:

```python
from anthropic import AsyncAnthropic

client = AsyncAnthropic()

# tools: your list of tools
await client.beta.environments.work.worker(workdir="/workspace", tools=tools).handle_item()
```